**Building an array from command-line flags in `ant`**

Some Claude API requests need a list: several tools, several events or several messages. The `ant` CLI assembles such a list one element at a time, so you give the same flag once per entry. The flags that work this way include `--tool`, `--event` and `--message`. To equip a Managed Agent (beta) with both the agent toolset and your own `search_docs` tool, pass `--tool` twice:

```sh
ant beta:agents create --name "Research Agent" --model '{id: claude-opus-5-6}' \
  --tool '{type: agent_toolset_20260401, default_config: {permission_policy: {type: auto}}, configs: [{name: web_fetch, enabled: true}, {name: web_search, enabled: true}]}' \
  --tool '{type: custom, name: search_docs, description: Search the docs, input_schema: {type: object, properties: {query: {type: string}}}}'
```